When an agent built on the Claude API works through a loop, its user waits for all of the calls and also for whatever happens in the gaps between them, so the entire task is the span to time. For one response, the corresponding span runs until that response is complete. The measure of waiting until completion is named time to finish, and the abbreviation TTLT is also used for it.